# Tracing four requests through Agent Proxy in Claude Tag

Agent Proxy is the network layer of Claude Tag. Requests such as a `curl` command that Claude runs in a channel travel through it, and it compares them with domain entries, the allow and block rules stored in Claude Tag Bundles. A matching allow entry passes the request, and a matching block entry refuses it. The Claude Tag API that manages these entries is in beta and open only to Claude Enterprise organizations.

Assume this setup, with no credentials and all entries at their defaults:

- A Bundle attached to the workspace blocks `uploads.example.com`.
- One Bundle attached to the channel allows `uploads.example.com`, `status.example.com`, and `files.example.com`.
- A second Bundle on the same channel blocks `files.example.com`.

**Request 1: `GET` to `uploads.example.com` on port 443.** Two entries match. Bundles on a channel rank ahead of Bundles on its workspace, so the channel's allow entry decides and the request goes through. A workspace block alone does not keep a host blocked everywhere; every Bundle has to be checked.

**Request 2: `GET` to `files.example.com` on port 443.** Both matching entries sit at the channel level. Within one level the block entry wins, so the request is refused.

**Request 3: `GET` to `news.example.com`.** Nothing names this host. The outcome depends on the network access setting of the channel's environment, the sandbox where Claude works.

**Request 4: `POST` to `status.example.com`.** Again nothing matches, because a default allow entry covers only `GET`, `HEAD`, and `OPTIONS`. The environment's setting is not consulted this time. An entry names the host while permitting only some methods, and Agent Proxy therefore refuses the unmatched request. An entry limited to some paths has the same effect.